A fitness app's deploy pipeline on GitHub Actions needs short-lived access to one Claude workspace. Its developer has already registered GitHub as a token issuer (`issuer`) and created a service account (`sa`), but nothing connects the two.

A federation rule, part of workload identity federation in the Admin API, makes that link. With the Python SDK (releases from August 26, 2026 on) and an `org:admin` OAuth token:

```python
client.beta.organization.federation.rules.create(
    name="gha-deploy",
    issuer_id=issuer.id,
    match={"audience": "https://api.anthropic.com",
           "claims": {"repository_id": "<repo-id>", "repository_owner_id": "<owner-id>",
                      "ref": "refs/heads/main", "event_name": "push"}},
    target={"type": "service_account", "service_account_id": sa.id},
    workspace_id="wrkspc_...",
    oauth_scope="workspace:developer",
    token_lifetime_seconds=600,
)
```

`match` selects which tokens qualify, and `target` names the service account. `workspace_id`, `oauth_scope` and `token_lifetime_seconds` set the workspace, the scope and the token lifetime, which is 600 seconds in this example. Token exchange also requires the service account to be in that workspace.